**Biggest savings first, right? That's how I planned to sequence our Claude API cost work.**

No. A ranking by savings ceiling, the most each lever could save, tells you which levers deserve attention. The order of application follows a different rule.

Free wins go first: prompt caching, input-token hygiene, loop hygiene, output-token hygiene and batch processing. They lower spend without lowering output quality, and caching stays on permanently. Tradeoffs go last: budgets, effort, model choice and multi-model architectures. Each changes what the model can do, and overshooting costs quality.

Even with an effort change ranked first, caching ships ahead of it when both are on the shortlist. Label the shortlist as ranked by savings ceiling so that nobody reads it as a schedule.